Four old roommates are traveling together, and Amara, who did the planning in Claude, has been pasting pieces of the schedule into a group chat where replies get lost. Sharing the document itself is simpler. Claude creates artifacts, pieces of content it produces in a conversation, that can be shared. It also creates files that open directly in workspaces such as Google Drive. Amara shares the itinerary with the group and collects their input.

When one friend wants a later dinner and another suggests a different neighborhood, she has two routes. She can make adjustments directly in the file, or she can revisit her chat with Claude to run additional research or have it make the changes.